**Two connect token Secrets in the namespace after a Claude Enterprise MCP tunnel ID fix on Helm, plus `mcp-tunnel`. Which one goes?**

Delete the old connect token Secret. It is the one whose name you recorded from `tunnel.connectTokenSecret` before you created the replacement, which is named `tunnel-connect-` followed by a timestamp. The deletion belongs to the final cleanup, after the correct value is deployed, and it applies only if you stored a new connect token during the domain or ID correction.

Keep the `mcp-tunnel` Secret. For an install with another install name, read that name in place of `mcp-tunnel`. On a research preview tunnel, these instructions hold only for release 3.0.0 or later.